For a $1.25 ceiling on what one agent session may spend, a Python developer using Claude Managed Agents (beta) writes the figure as the cent string `"125"`, pairs it with `USD`, and sets the type to `limit`:

```python
cap = {"type": "limit", "max_list_cost": {"amount": "125", "currency": "USD"}}
session = client.beta.sessions.create(
    agent=agent.id, environment_id=environment.id, budget=cap
)
print(session.id, session.budget.max_list_cost.amount)  # sesn_01... 125
```

The agent and environment are created separately beforehand, and Amazon Bedrock users should expect most session samples to need adjusting. The dictionary goes in the `budget` argument of `client.beta.sessions.create`.